An excavator operator curious about the unit mounted on his machine asks what happens after it notices someone walking behind him. In Presien's architecture, computer vision models run on the machines themselves and generate a continuous stream of detection events. Examples include a worker in a blind spot, an excavator operating too close to a boundary, or a vehicle moving without a spotter. Those events flow to the cloud, where Presien's vision-language model processes them and stores them alongside machine telemetry, company safety policies and government regulations. Anthropic's case study of Presien explains that Claude then connects to this stored data through MCP servers as part of /loop, Presien's platform for reasoning over live worksite data.